Users of a gym's membership assistant ask about opening hours, and the quoted evidence under the answer also covers cancellation fees and parking. The developer sent the whole policy page as one lump of text in a `search_result` block, the Claude Messages API structure for citable content.

The smallest thing that can be cited is a text block. Supported models such as `claude-opus-5-6` cite whole blocks of a search result and never a substring, so the citation's `cited_text` can contain sentences the answer didn't use. Narrower citations come from dividing `content` into smaller blocks:

```json
{
  "type": "search_result",
  "source": "kb://gym-policy",
  "title": "Membership Policy",
  "content": [
    {"type": "text", "text": "Hours: open 6am to 10pm."},
    {"type": "text", "text": "Cancellation: one month's notice."},
    {"type": "text", "text": "Parking: free for members."}
  ],
  "citations": {"enabled": true}
}
```

A citation covering only the hours block now returns that one line as `cited_text`.